**Q: I'm writing a dispatcher for browser tool calls from the Claude platform's beta Messages API. What do the tool use blocks have in common, and what differs per tool?**

Blocks such as `BetaBrowserCloseTabToolUseBlock` and `BetaBrowserDoubleClickToolUseBlock` share one layout. Each has `type: "tool_use"`, a string `id` matching the pattern `^[a-zA-Z0-9_-]+$`, `toolset_name: "browser"`, and an optional `caller` indicating which party invoked the call. The parts that vary are `name` and `input`. The close-tab block has the name `"close_tab"` with a `BetaBrowserCloseTabInput`, and the double-click block has the name `"double_click"` with a `BetaBrowserDoubleClickInput`. Here is a close-tab block with made-up values:

```json
{
  "type": "tool_use",
  "id": "example_id-1",
  "input": { "tab_id": "<tab_id>" },
  "name": "close_tab",
  "toolset_name": "browser"
}
```